Tomasz, an actuary at an insurer on Claude Enterprise, can't pass his pricing add-on to a teammate, although colleagues in other departments share theirs freely and the organization's sharing switches are on. He holds a custom role.

On Enterprise, a member with custom roles needs sharing capabilities in addition to the organization-wide switches. An administrator opens **Organization settings > Roles**, selects the role, and sets them on its **Capabilities** tab:

* To share a skill or plugin with people, the member needs **Share skills and plugins with org members**.
* To share with user groups, the member needs both **Share skills and plugins with org members** and **Share skills and plugins with groups**.

A role can't grant a capability that is off for the organization, so the matching settings under **Policy**, **Skill sharing** and **Share with groups**, have to stay on too.